A developer for a recipe app sends Claude the same cooking guidelines with each chat turn, but her code lightly rewords them every time for variety. She had set things up so that Claude would reuse its earlier processing, and the expected savings are not appearing.

The feature involved is prompt caching, where Claude saves its work on an input in a cache and reads it back later. It requires exact matches, so it is only useful when an application repeatedly sends the same content. Reworded guidelines are different content. The fix is to send one fixed version on every turn.

Repetition of this kind happens extremely frequently in conversational applications, which resend earlier messages, and in document analysis workflows, which return to the same text. The repeats need to come quickly: the Claude Academy course on Google Cloud's Vertex AI gives the cache a 5-minute lifespan.